Claude Code's install command for macOS and Linux, `curl -fsSL https://claude.ai/install.sh | bash`, hands its script to `bash`, so it is the wrong command to copy onto a Windows PC. On Windows, run `irm https://claude.ai/install.ps1 | iex` in PowerShell instead. A user who ran the macOS/Linux version by mistake and needs to make that switch may see Windows answer with `'bash' is not recognized as the name of a cmdlet`.